A 1M-token context window, the size offered by Claude Fable 5.2, Claude Opus 5.6, Claude Sonnet 5.6 and Claude Haiku 5.5, fits roughly 555k words on the current tokenizer. Measured in Unicode characters, that is about 2.5M. The current tokenizer was introduced with Claude Opus 4.7. The larger estimate of about 750k words per 1M tokens describes models from before that tokenizer and should not be applied to these four models.